If Claude used a connector tool marked **Needs approval** and never asked you, the conversation's permission mode may be the reason. One mode in the unified Claude experience lets Claude move through a task without stopping at every step, relying on automated safety checks ahead of most actions, and such tools can run unprompted unless one of those checks flags them. That mode is **Auto**. It may already be selected by default on a Pro, Max, Ultra, or Team plan, so confirm the mode before beginning.